**Python SDK: shortest way to write a skill-generated file from Claude to disk?**

Two calls to the Files API do it, one to fetch the content and one to save it:

```python
file_content = client.files.download(file_id)

file_content.write_to_file("downloaded_file.txt")
```

Replace `"downloaded_file.txt"` with the local path you want. The `file_id` comes from the Messages response in which the file was created: look in its `bash_code_execution_tool_result` content block, which carries the ID of the generated file.

This pattern applies to files that skills or the code execution tool created. Passing the ID of a file that you uploaded yourself won't work, because uploads cannot be downloaded and the request returns a 400 error.